**Self-rasterized pages for PDF coordinate work with Claude**

Self-rasterizing means converting PDF pages into image files in your own code before sending them to Claude. It is the route to take when bounding boxes or points on PDF content are needed. Each page image is then pre-resized to the size Claude would process, so the returned coordinates match it one-to-one. Claude's PDF support is unsuited to this job: it renders pages server-side at dimensions the developer doesn't control, and the coordinates it yields can't be reliably mapped onto the page.